Oliver, product counsel at a company with users in several US states and the UK, is asked which law gives a particular customer the right to erase her account. He wants an answer he can check line by line.

For each right invoked, the dsar-response skill in Anthropic's privacy-legal plugin (claude-for-legal repository) tells Claude to identify whose law applies: GDPR, UK GDPR, CCPA/CPRA, other US state privacy laws or sectoral regimes. Claude is to cite the controlling statute or regulation with pinpoint references to the article or section, the scope of the right and any carve-outs. It must also note effective dates, since data subject rights are amended frequently, with new state laws each legislative session. Where a rule is unconfirmed, the instruction is to flag uncertainty and escalate for attorney verification rather than state it.